**Adoption measures and return measures compared**

Roy Arsan (Applied AI, Anthropic) and Ivan Nardini (Developer Relations Engineer, AI/ML, at Google Cloud) present the webinar "How to control costs and show ROI for Claude Code on Google Cloud." The version available on demand is a pre-recorded rebroadcast of their 1 September session. Among its topics are two kinds of measurement, one for adoption and one for return on investment (ROI).

| | Adoption | Return |
|---|---|---|
| Purpose | Measuring AI adoption across an organization | Showing the return on a Claude Code on Google Cloud investment |
| Measures named | Active developers, session counts, how teams are using skills and plugins | Commits, pull requests, cost per commit |

The adoption measures describe use. Active developers and session counts are quantities, while the use of skills and plugins concerns how teams work with Claude Code.

The return measures are what the webinar calls productivity signals. It teaches teams to connect usage data to these signals in order to show what the investment returns. Commits and pull requests are units of development work, and cost per commit relates spending to one of those units.

A team asked how many developers are active would turn to the adoption measures. A team asked what each commit costs would turn to the productivity signals.